# Editing a reference image with nano-banana-2 in QuickDesign's UGC pipeline

The quickdesign plugin in the GitHub repository anthropics/claude-plugins-community contains a skill with a pipeline for UGC (user-generated-content style) talking-avatar videos. Each video segment is rendered by Seedance 2.0 from a reference image. When a segment needs a new angle or a changed state, Claude creates that reference by editing the original image with the model nano-banana-2. In prompts, `@Image1` stands for the supplied image.

The choice of verb comes first. The skill asks for an edit-style opening, `Edit @Image1: ...`, and rejects compose-style openings such as `Compose a vertical 9:16 frame...`. According to the skill, the compose form makes nano-banana-2 generate a fresh picture with an AI look, and the avatar's lighting, grain and lo-fi authenticity are lost.

The body of the prompt has two jobs. One sentence holds everything in place: "Same person, same outfit, same setting, same lighting, same props." The rest names only what differs, for example "3/4 side profile from the right" or "looking surprised, eyes wider". Scene details already visible in the reference stay out of the prompt, since the skill reports that nano-banana-2 re-paints whatever is listed again and drift accumulates.

Words that promise higher quality are also removed. "Photo-realistic", "studio quality" and "8K" trigger regeneration, the skill says, so a UGC edit is anchored instead with "match the lighting and grain of @Image1".

An edit is not finished when the image comes back. Claude checks that the person is still the same person before the segment is submitted, and if the face has drifted, it generates the edit again.